**Sharing a plain HTTP link with the team**

After a successful demo on her own machine, the developer of a crossword-generation tool moves the self-hosted Claude Managed Agents server to a shared host. She posts its `http://` address in the team chat, and nobody can sign in to the web page.

That page is the server's console, and over plain HTTP its sign-in works only at `localhost` or `127.0.0.1`. Her demo ran at `localhost`, so it worked. A shared hostname over plain HTTP is neither of the two permitted addresses.

The fix is to serve the console over HTTPS by putting a proxy that terminates TLS in front of port 8400. Colleagues then use the HTTPS address, such as `https://cma.example.com/`. That address also has to be added to the identity provider application registered for the terminal login.